An engineering director has forty developers using an AI coding tool, each set up differently. Her current method is a monthly email asking people to copy her settings, and she cannot tell who changes them afterward.

Claude Code offers better tools for team security. Managed settings enforce organizational standards, which replaces the email. Approved permission configurations can be shared through version control. For visibility, OpenTelemetry metrics let her monitor Claude Code usage. For mid-session edits, `ConfigChange` hooks can audit or block settings changes during sessions, so she can choose between recording a change and stopping it. One recommendation is not technical: team members should be trained on security best practices.